A backend developer's Python service has two Claude clients. One answers customers, and the other runs a nightly bulk-labeling job whose thousands of requests bury the interesting traces. He has been filtering them out in every dashboard query. The `anthropic` Python SDK offers a per-client switch for its OpenTelemetry tracing (beta): passing `open_telemetry=False` to the constructor turns spans off for that one client.

```python
customer_client = anthropic.Anthropic()
batch_client = anthropic.Anthropic(open_telemetry=False)
```

The option fits because the SDK emits into the global tracer provider, which is shared across the process. `customer_client` keeps producing spans through that provider, while `batch_client` produces none. He can check the effective settings of a client by printing its `open_telemetry` attribute, for example `customer_client.open_telemetry`.